Two complaints reach the developer of a deal-screening tool in the same week. An analyst says that a generated valuation assumed unrealistic growth forever. The import job, meanwhile, broke because the agent split its numbers across three files.

One rubric can address both. In Claude Managed Agents (beta), an outcome has the agent revise its work until a grader finds that it satisfies a rubric, a markdown list of criteria. Those criteria may cover the substance of the work and the form of the deliverable side by side, as in this excerpt for a discounted cash flow model:

```markdown
## Cost Structure
- COGS and operating expenses are modeled separately

## Terminal Value
- Terminal growth rate does not exceed long-term GDP growth

## Output Quality
- All figures are in a single .xlsx file with clearly labeled sheets
```

The first two check financial content and the third checks format. The grader scores each independently once the rubric is sent on `user.define_outcome`.